A parking-garage app answers "is level 3 full?" and its developer wants no reasoning step at all. One shared TypeScript config sends `thinking: { type: "disabled" }` to whichever Claude model is selected. Some selections work, while others fail with HTTP 400.

The Claude API treats this switch differently by model. Claude Opus 5.6, Claude Sonnet 5.6 and Claude Opus 5.5 always think, so they reject `{ type: "disabled" }` with a 400, and no effort value changes that. Claude Opus 5 allows it conditionally: effort must be `high` or lower, and combining it with `xhigh` or `max` gives a 400.

A pair of fields that Claude Opus 5 accepts:

```typescript
thinking: { type: "disabled" },
output_config: { effort: "low" },
```

For the three always-thinking models, the config should omit `thinking` and lower `output_config.effort` instead.